**Environment fixes and new threads**

A corrected setup script runs again when the task goes to a new thread, so after editing the script in the environment, tell Claude in the project conversation to rerun the task that way. That is the remedy for "Setup script failed" in Claude Code Projects (public beta; Pro, Max, Ultra, Team, and Enterprise plans). Picking another environment under **Project settings > Environment** likewise applies to new threads, and it's the response to "The project's environment was removed". A thread is the session Claude starts for one task.